**Why an archived tag still appears on a project**

A tag may keep showing up in Claude Admin API responses after an owner has archived its tag key or its value. That is expected in the project tags beta, because archiving changes no project. For the same project, code can even submit that existing value again, and the request always succeeds without altering anything. The guarantee covers a value that the project already has, archived key or archived value alike.